**Q: Our Helm-deployed MCP tunnel in Claude Enterprise already has three clients running, so there's no spare slot. How do I fit in the extra install that a certificate option change needs?**

Free a slot first. Lower `gateway.replicaCount` on one of the existing installs and apply that change before you add the second install. Editing the value alone isn't the whole step, because the change has to be applied as well.

The reason is the client total: pods and hosts across all installs should number at most three, or one can be refused, and the second install counts toward that total alongside the first. With room made, choose the second install's own `gateway.replicaCount` so that the sum stays within three tunnel clients.